**I'm a new paralegal and have never set any of this up. Are there walkthroughs for using Claude on things like NDAs?**

There are. The legal tutorials on Claude.com are step-by-step guides, and NDA triage is one of the topics they cover. They also cover contract review, legal research workflows, and installing the legal plugins, along with further topics beyond those four. Anthropic lists these tutorials as a resource in its guide "Claude for the legal industry." Because installation of the legal plugins is among the subjects, the Claude.com tutorials address setup as well as legal tasks such as reviewing a contract or triaging an NDA.